**Q: After setting `multiagent.type` to `multiagent_20261001`, I expected my agent to get an advisor automatically. Why doesn't it have one?**

The advisor is the one setting that starts disabled. In Claude Managed Agents (beta), this block has three settings that you toggle independently:

- `workflows` turns on dynamic workflows. It's enabled by default, and `workflows.predefined_agents` holds up to 20 agents.
- `subagents` turns on delegation, both to agents you list and to agents the agent defines itself. It's enabled by default, and `subagents.predefined_agents` holds up to 20 agents.
- `advisor` adds a model that the agent consults for guidance. It's disabled by default and lists no agents; you set a `model`.

To turn it on, send `"advisor": {"type": "enabled", "model": "claude-opus-5-6"}`. Neither this type nor advisor models are available on Amazon Bedrock.